A note-taking app has dozens of API keys, yet its shell script lists exactly 20 of them after the switch to the Usage and Cost Analytics API, which is in beta. The script sends no `limit` and reads only the first response.

That number is the default page size. In this API, `limit` counts rows per page, accepts 1 to 1,000, and defaults to 20. The legacy Usage and Cost API used the same name to count time buckets per page. Now the page count depends on how many combinations have data, so it can't be worked out from the dates alone.

A raw HTTP client should raise `limit` and still follow pagination to the end. The Python SDK fetches later pages as results are read, so there `limit` sets only the page size:

```python
import anthropic

client = anthropic.Anthropic()

rows = client.beta.organization.analytics.usage.list(
    starting_at="2026-09-01T00:00:00Z",
    ending_at="2026-10-01T00:00:00Z",
    group_by=["model"],
    limit=1000,
)
```